**Debugging thread names in an async Claude integration (Java). Is there a simple rule for which callback lands where?**

It depends on how and when the callback is attached. In the Anthropic Java SDK, the completion executor is the per-client executor that starts async requests and processes their responses. The cases are these:

- A callback chained with a method like `thenApply` before the call completes runs on the completion executor.
- A callback added after the future has completed runs on the thread that adds it.
- Methods with an `Async` suffix, such as `thenApplyAsync`, don't use the completion executor.
- Handlers for async streams run on a different executor, the `streamHandlerExecutor`.